**Getting a 400 on a summarize request. My history includes some async tool results. Related?**

Check their status. With async tools on the Claude Messages API, a `tool_result` block can have `status: "running"`. If even one such block is in `messages`, a request that sets `compaction` (on-demand compaction, beta header `compact-2026-09-04`) returns a 400 error.

What counts is whether the block is present, not whether the tool is still working. After the tool finishes, the error continues for as long as that `"running"` block stays in `messages`, so waiting and retrying the same history won't clear it. Sending the same messages to the token counting endpoint with `compaction` set returns the same error.